The `Authorization` header has to travel with requests to `/cma-server/console/features` on a self-hosted Claude Managed Agents server. Every proxy must pass that path, and it must pass it with the caller's own `Authorization` header. This requirement is one of the causes to check when risk detection isn't in the console, alongside the server's release, its settings, and its database tables and privileges.